VS Code's **About** dialog shows which version of VS Code you are running, and it is the place to check when the Claude icon of the Claude Code VS Code extension isn't visible. The Claude icon normally appears at the top right of the editor and in the Activity Bar on the left. Confirm that the version shown in the dialog is 1.94.0 or later.